A construction software vendor keeps adding instruction packages to its Claude-based site assistant. At five, the right one was chosen reliably. At fifteen, a permit question sometimes gets the budgeting package, and sometimes no package is used at all.

These are Agent Skills, and the symptom concerns recall: selecting the relevant Skill for a request. Each Skill's metadata, its name and description, competes for attention in the system prompt. With too many Skills active, the right one might not be selected, or relevant ones might be missed entirely.

The general guideline is to limit how many Skills are loaded simultaneously. To find the practical limit, the developer uses the evaluation suite to measure recall accuracy as Skills are added and stops adding when performance degrades. That point is found by measurement, separately from the Claude API maximum of 20 Skills per request.